**Naming messages and blocks in beta Claude API calls from C#**

Code that sends or reads conversation content through `client.Beta.Messages.*` needs the prefixed names in version 13.1.0 of the Anthropic C# SDK. A user turn in a request is a `BetaUserMessageParam`, the reply is a `BetaMessage`, and a tool call inside the reply is a `BetaToolUseBlock`. Every block param type, meaning a block placed in a request, starts with `Beta` too. When looping over the reply's content, declare each item as `BetaContentBlock` and not `ContentBlock`, even though `Anthropic.Models.Beta.Messages` leaves some other names unprefixed.

```csharp
foreach (BetaContentBlock block in resp.Content)   // resp is a BetaMessage
{
    if (block.TryPickToolUse(out BetaToolUseBlock? tu)) { /* handle the tool call */ }
}
```